**`actor.user_id` and `actor.email_address`**

`actor.user_id` and `actor.email_address` identify the member on a Claude Academy enrollment in the Admin API, and exist only when `actor.type` is `user_actor`. The first is the user ID that List members also returns. The second is the member's verified email address, or `null` if they have none. Anthropic can add other actor types.

```json
"actor": {
  "type": "user_actor",
  "user_id": "user_01J3K4L5M6N7P8",
  "email_address": "sam@example.com"
}
```